Mateo builds plugins for a marketing agency whose staff track work in a cloud service. He wants Claude Code to reach that service without colleagues installing a server or handling tokens themselves.

For cloud services, the plugin-dev mcp-integration skill says the best fit is an SSE (Server-Sent Events) server, a hosted kind of Model Context Protocol (MCP) server with OAuth support. Official hosted MCP servers such as Asana and GitHub are among its listed use cases. The configuration takes `"type": "sse"` and a `url`:

```json
{
  "hosted-service": {
    "type": "sse",
    "url": "https://mcp.example.com/sse"
  }
}
```

No local installation is needed. OAuth flows are handled automatically: each of Mateo's colleagues is prompted on first use, and Claude Code manages the tokens. Mateo swaps the example address for his service's MCP endpoint.